**Q: We've run Claude Code on Claude for Teams for a while and the company has grown a lot. What would moving up to Enterprise actually give us that we don't have now?**

Claude for Enterprise adds three things to what Claude for Teams offers: domain capture, role-based permissions, and the compliance API. It's aimed at larger organizations with security and compliance requirements, whereas Claude for Teams is best for smaller teams.

The Teams plan already includes collaboration features, admin tools, SSO, billing management, and server-managed settings for organization-wide Claude Code configuration, so none of those is a reason to upgrade. Judge the move on whether you need the three additions. Unlike the self-service Teams plan, Claude for Enterprise is arranged by contacting Anthropic sales.